**A channel's branch moved but Claude Code users got nothing**

A maintainer advances the `stable` branch that a release-channel marketplace points at, yet users of that channel still run their cached plugin. The move went unnoticed because Claude Code finds updates through version comparison, and the version did not change. With two channels aimed at two refs of the same plugin, there are two workable setups: declare a different `version` in each ref's `plugin.json`, or drop `version` so that the commit SHA tells the refs apart.